Daniel is a telecom engineer asked to automate how his company's phone lines and numbers are set up for Zoom audio. Before writing code, he wants an overview of which permissions exist and how they are named.

The relevant table is SIP Connected Audio, under Zoom Meeting in `granular-scopes.md`, the OAuth scope reference of the partner-built Zoom plugin for Claude. Every scope (permission string) there begins with `sip_connected_audio:`, then an action such as `read`, `write`, `update` or `delete`, then one of five resources: `callout_countries`, `internal_numbers`, `settings`, `trunks` or `numbers`. A suffix always follows. Some endpoints list both `:admin` and `:master`, some only `:master`, and none has an unsuffixed form. Two examples:

```
sip_connected_audio:read:settings:admin
sip_connected_audio:write:trunks:master
```

Note that `internal_numbers` and `numbers` are separate resources.